**Q: Finding GitHub's numeric IDs for a federation rule**

*I'm filling in variables for an Anthropic federation rule in Terraform, and I have no idea where to look up my repo's ID or the owner's ID. Also, number or string?*

Strings. The `repository_id` and `repository_owner_id` claims that the `anthropic_federation_rule` matches for GitHub Actions hold numeric IDs, but you declare the Terraform variables that feed them (for example `github_repository_id` and `github_repository_owner_id`) as strings. One `gh` command prints both values:

```bash
gh api repos/example-org/research-agents --jq '.id, .owner.id'
```

Swap `example-org/research-agents` for your repository's full name. The output lists the repository's ID first and the owner's ID second, so the first value goes to `repository_id` and the second to `repository_owner_id`.